**Earlier versions of `AnthropicBedrock`**

An earlier version of `AnthropicBedrock`, the SDK client for Claude on Amazon Bedrock (`bedrock-runtime`), leaves a request unattributed unless you add the user profile ID yourself. That ID is what connects a request to an end customer, and Bedrock reads it from the request body. The latest version of the client accepts the ID and places it for you. Upgrading comes with a check, though: find out first which models need an earlier SDK version.